**My MCP server needs a PDF from the user, so my tool description just says "paste it as base64 or give me the path." It works, more or less. Is anyone treating this as a real problem?**

Yes. That pattern is the reason the Model Context Protocol's File Uploads Working Group was formed. Its charter, first dated 2026-04-23, observes that servers needing a file from the user fall back on prose instructions that ask for base64 strings or local paths. It names two harms: the user experience is inconsistent, and end users are left dealing with encoding details. The group's answer is to let servers declare file inputs so that hosts can show a native file picker and pass the chosen content along. The proposal for this, SEP-2356, had Draft status as of 2026-10-21.